The plan snapshot in the Claude for Financial Advisors pre-meeting template summarizes a household's financial plan. Its heading names the planning platform and the date the plan was last updated. It then shows net worth with assets and liabilities, probability of success as a percentage, and each goal with its initial expense and starting year. The template's instruction for these numbers is "Figures exactly as the planning platform returned them, never recomputed."